**Q: My VP says the companies winning with agentic coding are simply the ones that moved fastest, and that Anthropic says so too. True?**

Anthropic said otherwise. Its guide "Scaling agentic coding across your organization," which reflects insights as of August 2025, stated: "The organizations seeing the most success aren't those who move fastest, but those who build the strongest foundations."

The advice that follows that sentence points the same way. Anthropic tells organizations to start small with a pilot group, build internal expertise, and create the infrastructure for success before they scale deliberately. This is Anthropic's observation from that point in time, and the guide itself notes that best practices for agentic coding continue to emerge.